Redefining a tool under its existing name changes the `tools` set that earlier thinking blocks were signed against, so Claude API models with preserved thinking (Claude Haiku 5.5, for one) treat it as a prefix edit. A connector re-listing its tools has the same effect. Renaming the tool and withdrawing the old one is possible but seldom pays off; the natural append-only route is the `inline-tools-2026-09-15` beta. Compaction has a parallel gap: retaining a verbatim tail or compacting in the background has no natural append-only version outside the `compact-2026-09-04` beta. Neither beta should be assumed present on every platform.